**`enable_zapier_action`**

`enable_zapier_action` is the Zapier MCP tool that the build-connector skill in Anthropic's small-business plugin calls to turn on an action. The call includes three things: the `selected_api` identifier that came from `discover_zapier_actions`, the specific action chosen from the owner's scope, and `app_display_name`. The last of these makes confirmations read as a name such as "Gmail," never a raw API ID.